**Annotated token: three claims Okta sends to the Claude API**

Suppose an Okta service application obtains an access token with the `client_credentials` grant and plans to exchange it with Anthropic under Workload Identity Federation. Three of the decoded claims, shown without the rest, could look like this:

```json
{
  "iss": "https://acme.okta.com/oauth2/aus1a2b3c4d5e6f7g8h9",
  "sub": "0oa1b2c3d4e5f6g7h8i9",
  "aud": "https://api.anthropic.com"
}
```

Each claim has a counterpart in one of two Anthropic resources: the federation issuer, which registers the Okta server, or the federation rule, which matches tokens and targets a service account.

**`iss`.** Okta fills this with the issuer URL of the authorization server, in the form `https://<your-domain>.okta.com/oauth2/<auth-server-id>`. On the built-in default server the path is `/oauth2/default`. Enter this custom authorization server URL as the federation issuer's `issuer_url`.

**`sub`.** For a service app on this grant, the subject is the application's Client ID. A rule with `"subject_prefix": "0oa1b2c3d4e5f6g7h8i9"` in its `match` block picks out this workload.

**`aud`.** This value comes from the audience configured on the custom authorization server, and you have no choice about it. Anthropic compares `aud` to the fixed value `https://api.anthropic.com`, so the Okta audience has to be that URL. Anthropic's example rule repeats it as `match.audience`.

A token may carry more. If the Client ID is not what you want to match on, add a claim to the access token from the authorization server's **Claims** tab. That step is optional. The rule can then test the custom claim in place of `sub`, through either the `claims` map or a `condition` written in Common Expression Language (CEL).